Sending an event to an existing session on Claude Models on Google Cloud (Anthropic managed) uses `POST /v1/sessions/{session_id}/events`, which Google Cloud IAM authorizes with `sessions.update`. An application that updates the session through `POST /v1/sessions/{session_id}`, or that adds, changes or removes session resources, depends on that permission too. Even `DELETE /v1/sessions/{session_id}/resources/{resource_id}` checks `sessions.update` and not `sessions.delete`. A caller holding only `roles/claude.viewer` gets an HTTP 403 error, since the predefined roles that carry it are `roles/claude.user` and `roles/claude.admin`.